Bringing a PDF or an image into an AI app built in the Claude app became an announced option through an update that Anthropic dated July 17, 2025. The notice said users could upload those two file types, and more, into their artifact. It appears at the top of Anthropic's article on Claude-powered artifacts, titled "Build and share AI-powered apps with Claude."